Admins who have a vetted copy of a Claude Code plugin in their organization's own managed marketplace can shift people over to it. Whether the plugin was enabled carries over, and so do any options that are not secret. Anthropic's changelog for December 14–18, 2026 names the managed setting that handles this: `pluginRedirects`.